**Connectors hold credentials in Claude Tag**

A connector in Claude Tag (Claude in Slack) defines a system Claude can reach and the credential used for it. It stores that credential outside the sandbox where sessions run and attaches it to matching requests at the network layer. This makes a connector the place for any API key, token, or other credential. An environment variable is never the place, because every session on the environment reads those variables and Claude can print them.